The AWS Imagine grant submission from the Epilepsy Foundation was put together in a single day by David-Alexandre Jost, its Chief Technology and Innovations Officer, working with Claude. The submission concerned Sage, the Foundation's AI epilepsy assistant. Jost said he had used Claude daily for about six months by then, so it already had context on how he talks about Sage's technical pieces and how he thinks about the strategy. In his words: "Without Claude, I would have likely had to spend 4x as much time on this grant."